**`CLAUDE_CODE_ENABLE_FINE_GRAINED_TOOL_STREAMING` on Bedrock AWS GovCloud**

`CLAUDE_CODE_ENABLE_FINE_GRAINED_TOOL_STREAMING=0` turns off a behavior that Claude Code 2.1.346 (December 11, 2026) introduced for Bedrock on AWS GovCloud: showing long file writes as they're made. The change applied where `ANTHROPIC_BEDROCK_BASE_URL` names the GovCloud host. To turn it off, set:

```
CLAUDE_CODE_ENABLE_FINE_GRAINED_TOOL_STREAMING=0
```